# MCP tasks in the Claude Code VS Code extension and the desktop app

An MCP task is a long job, such as a report export or a build, that a Model Context Protocol (MCP) server runs itself. Claude's tool call in the main conversation returns once the server accepts the job, and Claude Code follows the task by checking its status.

## Requirements

The VS Code extension and local sessions in the desktop app can both run MCP tasks. Each needs two things:

- Claude Code v2.1.331 or later
- A session that fetches feature flags

A claude.ai connector used in the desktop app adds a third requirement, which is Claude Desktop v18.57950.2 or later.

The place where a server is configured also matters. A server that comes from `claude_desktop_config.json` doesn't get tasks. To run its tools as tasks, add that server to the Claude Code CLI first and work from a terminal session.

## Watching and stopping a task

After the server accepts the job, the task can be viewed or stopped. The location depends on the app:

| App | Where the task appears |
| - | - |
| VS Code extension | `/tasks` |
| Desktop app | **Background tasks** pane |

## Questions from a connector's task

A running task can ask you for input. When the task belongs to a claude.ai connector and runs in a local desktop app session, a card appears, and you give your answer there. Some sessions can't display the question at all. In that case the desktop app asks the connector's server to cancel the task.